The reviewer agent for a sailing-school lesson planner keeps citing blog posts it looked up, while the maintainers want comments based on their own code. They still need its other built-in tools and its GitHub access.

Claude Managed Agents (beta, header `managed-agents-2026-04-01`) lets one agent list both kinds of tools. `agent_toolset_20260401` supplies the built-in tools, and an `mcp_toolset` entry connects the GitHub MCP server declared in `mcp_servers`. The `configs` list on the built-in entry switches off `web_search` and `web_fetch`. In Python:

```python
agent = client.beta.agents.create(
    name="Code Reviewer",
    model="claude-opus-5-6",
    system="You are a code review assistant with access to GitHub.",
    mcp_servers=[{"type": "url", "name": "github",
                  "url": "https://api.githubcopilot.com/mcp/"}],
    tools=[
        {
            "type": "agent_toolset_20260401",
            "configs": [
                {"name": "web_search", "enabled": False},
                {"name": "web_fetch", "enabled": False},
            ],
        },
        {"type": "mcp_toolset", "mcp_server_name": "github"},
    ],
)
```

`configs` sits on the `agent_toolset_20260401` entry, and each disabled tool gets its own item.